Fatima manages her company's cloud firewall. A colleague asked which outbound destinations to open for VMs that run Claude Code runners directly, without containers.

These self-hosted runners send session traffic through the self-hosted Agent Proxy, currently in public beta. Where a network firewall exists outside the VM, such as the cloud's, it serves as the main egress control. Fatima allows outbound traffic only to:

* the Agent Proxy
* the hosts that the VM's own services need, such as the secret manager
* the Anthropic API, but only while direct access to the Anthropic API is open

A second layer still goes on the VM itself, as an nftables rule for the runner's user. It's needed because a cloud's firewall can leave the cloud's DNS resolver and metadata server open.